**Code Review: A Python MCP Client Wrapper**

A learner in the Claude Academy course "Introduction to Model Context Protocol" submitted this method for the `MCPClient` class in `mcp_client.py` and asked whether the class was needed at all.

```python
async def list_tools(self) -> list[types.Tool]:
    return await self.session().list_tools()
```

**Comment 1: return the tools, not the whole result.** The signature promises `list[types.Tool]`, but the session's built-in `list_tools()` method returns a result object that holds the tools in its `tools` field. Unwrap it:

```python
async def list_tools(self) -> list[types.Tool]:
    result = await self.session().list_tools()
    return result.tools
```

**Comment 2: keep the wrapper class.** This Model Context Protocol (MCP) client has two parts. The Client Session comes from the MCP Python SDK and is the real connection to the server. `MCPClient` is the custom class written around it to make the session easier to use. Because the session needs careful resource management, with connections cleaned up properly after use, the class takes over that cleanup and performs it automatically. Removing the class would leave that job to the application code.

**Comment 3: use the class as an async context manager.** Open it with `async with`, passing a `command` and `args` for the server:

```python
async with MCPClient(
    command="uv", args=["run", "mcp_server.py"]
) as client:
    result = await client.list_tools()
    print(result)
```

With the fix from the first comment, `result` here is the list of tools available on the server.